**Does Claude Platform on AWS reuse the Developer API keys from platform.claude.com, or is that a separate thing?**

It's separate. Claude Platform on AWS uses keys of its own, and you create them in the AWS Console. A Developer API key, by contrast, is the secret you create on the API keys page of the Claude Console (`platform.claude.com/keys/api-keys`) and send with each request. When your team works through Claude Platform on AWS, start in the AWS Console to get a key. How to send that key with a request is explained under "API key authentication" on the Claude Platform on AWS page.